**Q: I'm new to the Zoom Video SDK. What kind of class do I write to act as a custom camera on Windows?**

You write a C++ class that derives from `IZoomVideoSDKVideoSource` and overrides five callbacks: `onInitialize`, `onPropertyChange`, `onStartSend`, `onStopSend` and `onUninitialized`. The Send Raw Video example in the Zoom plugin (in Anthropic's knowledge-work-plugins repository) calls its class `VideoSource`. Its header includes `zoom_video_sdk_interface.h` and uses the `USING_ZOOM_VIDEO_SDK_NAMESPACE` macro. Trimmed to the callbacks, the declaration looks like this:

```cpp
#include "zoom_video_sdk_interface.h"

USING_ZOOM_VIDEO_SDK_NAMESPACE

class VideoSource : public IZoomVideoSDKVideoSource {
public:
    void onInitialize(IZoomVideoSDKVideoSender* sender,
                      IVideoSDKVector<VideoSourceCapability>* support_cap_list,
                      VideoSourceCapability& suggest_cap) override;
    void onPropertyChange(IVideoSDKVector<VideoSourceCapability>* support_cap_list,
                          VideoSourceCapability suggest_cap) override;
    void onStartSend() override;
    void onStopSend() override;
    void onUninitialized() override;
};
```